Finding APIs while designing an AI-powered app is the use that Postman Orbit is built for, according to its entry in the Claude marketplace, which calls it an agent-friendly search API. Claude users can reach that search through a marketplace plugin. The plugin that provides API discovery by way of Postman Orbit carries the name Orbit by Postman API and MCP Server.